The C# backend of a construction-bidding app fetches a customer's record from Claude Platform to confirm that the customer was flagged as qualifying for Anthropic's safeguards program. The field comes back empty, and the developer assumes that the flag was never saved.

That response proves nothing unless it was requested the right way. On a platform that offers Enterprise Frontier Safeguards (EFS) to its customers, the eligibility mark is checked on the customer's user profile. Retrieve the profile with the `platform-efs-attestation-2026-11-05` beta, then read `PolicyAttestations`, which is the field's name in C# and Go. The API calls it `policy_attestations`, and Java and PHP call it `policyAttestations`.

A request without that beta might return the field empty, so it can't confirm a mark. The developer should add the beta and read the profile again before deciding that the customer is unmarked.